Arjun keeps the household accounts in a spreadsheet he patched together over several years. Totals are typed in by hand, and nothing checks what gets entered in a cell. As a hobby programmer, he wants an example of generating a sturdier version from code.

Anthropic's Claude Agent SDK Excel Demo includes a Budget Tracker example for financial tracking, built with formulas and data validation. It is a Python script in the demo's `agent/` folder and requires Python 3.9+. After he activates a virtual environment there and runs `pip install -r requirements.txt`, the command is:

```bash
python create_budget_tracker.py
```

Formulas address his hand-typed totals, and data validation addresses the unchecked entries, so the script shows both techniques in one place. The Excel Demo is sample code for local development only and should not be deployed to production or used at scale.